**`tool_addition` with a full tool definition (beta)**

A `tool_addition` block in a system message can define a tool outright, in addition to naming one declared earlier. On the Claude API this covers two cases: a tool the application learns of after the conversation began, and a tool whose schema has changed. The request must carry the beta header `inline-tools-2026-09-15`, on a platform that takes it.

```json
{
  "role": "system",
  "content": [
    {
      "type": "tool_addition",
      "tool": {
        "type": "tool_definition",
        "definition": {
          "name": "get_weather",
          "description": "Get the current weather in a city.",
          "input_schema": {
            "type": "object",
            "properties": { "city": { "type": "string" } },
            "required": ["city"]
          }
        }
      }
    }
  ]
}
```